A technical writer, Kwame, sees Claude Code rewriting the wrong chapter of a README. He already entered a message saying which chapter he meant, and it is waiting in the queue, the list of entries submitted while Claude works. A second, unfinished thought sits in the input box. He wants Claude to stop and read the correction without seeing the unfinished text.

`Esc` does this. It interrupts the turn without submitting the draft in the input box. Claude Code keeps what was queued and sends it right away, so the correction reaches Claude and the half-written thought is not submitted.

`Esc` does not discard the queue. To remove queued messages, Kwame would press `Up` from the first line of the input box to take them back, then clear the box.